**How do I stop a profile mix-up from billing the wrong customer?**

*What worries me about Linked billing is a bug in our back end that puts customer B's user profile on customer A's request. Can the platform rule that out?*

It can, once you turn off operator-only authentication. That is the default mode in which your operator service account bills any linked customer by naming their user profile, with no customer token needed.

With it off, a customer can be billed only through their own OAuth access token, so a bug that names the wrong profile can't charge the wrong customer. Make the switch only after every customer's requests already use their own access token. This is part of the Claude Platform OAuth beta.